**Q: After the token exchange in the Zoom plugin's In-Client OAuth example, the backend returns the access token to the frontend, doesn't it?**

No, the frontend gets only `{ success: true }`. In this example from the partner-built Zoom plugin in Anthropic's knowledge-work-plugins repository, the backend keeps the tokens in the server session, with a comment that they should be stored securely in a session, Redis or a database:

```javascript
req.session.tokens = {
  access_token: tokenResponse.data.access_token,
  refresh_token: tokenResponse.data.refresh_token,
  expires_at: Date.now() + (tokenResponse.data.expires_in * 1000)
};

delete req.session.codeVerifier;
delete req.session.state;

res.json({ success: true });
```

It computes `expires_at` as `Date.now() + expires_in * 1000`, then deletes the PKCE code verifier and the state from the session. A failed exchange returns HTTP 500 with the error 'Token exchange failed'.